**Counting tokens in a streamed Claude response**

Adding up token numbers across several streaming events would overcount when each number already includes what came before. That is the case in the Claude Messages API: a value such as `"usage": {"output_tokens": 15}` near the end of a stream is the total so far. A client should read it as a cumulative figure and not sum it with earlier ones. This applies to the `usage` field of the `message_delta` event.